**Storage window before Claude Desktop 6.28899.2**

The **Storage** window of Claude Desktop on third-party (3P), which frees disk space used by a user's own sessions, could do more to Code sessions in earlier versions. Before Claude Desktop 6.28899.2, a user could also use it to delete inactive Code sessions and their conversations. In 6.28899.2 or later, the window removes the Git worktrees of the selected Code sessions, and the sessions and conversations stay.